Peter Alexander, Caitie McCaffrey, Kurtis Van Gent, Clare Liguori, Paul Carleton and Nick Cooper steer the Model Context Protocol (MCP) specification and the project's direction as its six listed current Core Maintainers. Final decisions rest with two other people, David Soria Parra and Den Delimarsky, who currently serve as MCP's Lead Maintainers, the role also known as Benevolent Dictator for Life (BDFL).